Lena has a working Python script that chats with Claude, and she wants it to produce a spreadsheet for her bakery's accounts. She adds one argument to her existing call and it crashes with `TypeError: Messages.create() got an unexpected keyword argument 'container'`. The `container` argument is where a request lists Claude Skills, such as Anthropic's `xlsx` skill for Excel files. According to the Claude Cookbook notebook "Introduction to Claude Skills" (October 2025), the regular `client.messages.create()` in the Anthropic Python SDK doesn't support it. Skills are in beta, so Lena switches to the beta method and passes the `betas` list:

```python
response = client.beta.messages.create(
    model="claude-sonnet-4-6",
    max_tokens=4096,
    container={"skills": [{"type": "anthropic", "skill_id": "xlsx", "version": "latest"}]},
    tools=[{"type": "code_execution_20250825", "name": "code_execution"}],
    messages=[{"role": "user", "content": "Create a monthly budget Excel spreadsheet"}],
    betas=["code-execution-2025-08-25", "files-api-2025-04-14", "skills-2025-10-02"],
)
```